**Q: "How we Claude Code" at Code with Claude: that's just a demo where you watch an Anthropic engineer work, right?**

No, participants do the work themselves. In the "How we Claude Code" workshop, led by Jason Schwartz of Anthropic, you configure a real repository the way Anthropic does internally. The setup covers four things: project context files, custom commands, hooks and subagents. After that you run one task twice, once with stock Claude Code and once with the tuned version, meaning the setup you have just configured. Because the task is the same in both runs, you can see for yourself what difference the configuration makes.